**Controlling models in Cowork, the unified Claude experience and Claude Code cloud sessions**

To decide which models members of a Claude Enterprise organization can use in Cowork or the unified Claude experience, go to Organization settings > Models. A model list defined in Organization settings > Claude Code > Managed settings won't do it, because that list doesn't reach either one. It does reach Claude Code cloud sessions. The list is named `availableModels`.